No list of apps appears for an owner who wants to know where members of a Claude Team or Enterprise organization have signed in with their Claude accounts. That matters at off-boarding, because a departing user has to be removed from each app, and removal from the Claude organization doesn't do it. The feature involved is signing in to other apps with Claude, now in beta.